"It works on my laptop," Aisha tells the new hire, who can't reach the staging server through the shortcut she sent. For years she has typed the nickname `stage` instead of the server's full name, and she used that nickname when she wrote this Claude Desktop link:

```text
claude://code/new?ssh_host=stage
```

This is an SSH link, which opens Desktop's page for starting a new Claude Code session on a remote machine and requires Claude Desktop v2.110.0 or later. The nickname is an alias defined in Aisha's `~/.ssh/config`. An alias used as the `ssh_host` value works only for users who have that entry in their own SSH config, and the new hire doesn't.

Either the new hire adds the same entry, or Aisha writes the real host name:

```text
claude://code/new?ssh_host=staging.example.com
```